**From a settled Slack discussion to an announcement, decision doc or memo**

When a campaign thread reaches agreement, someone still has to write it up. Posting a request in that very thread, with `@Claude` tagged, hands the job to Claude. State what kind of document you want (an announcement for the customer list), how long it may run (under 200 words) and what it must align with (a messaging doc linked earlier in the thread). Swapping the format to a status memo or decision doc keeps the structure intact. This is how marketing teams draft from threads with Claude Tag.